Counting words and multiplying by a guessed ratio is how a Ruby newsletter tool for neighborhood associations estimates the size of each streamed Claude draft. Its maintainer would prefer the real figure.

The Anthropic Ruby SDK reports it on the accumulated message, the final message that a stream from `client.messages.stream` provides. The output token count is `stream.accumulated_message.usage.output_tokens`. It is the final usage, available when the stream has ended, and `accumulated_message` waits for that end.

```ruby
stream = client.messages.stream(
  model: :"claude-opus-5-6",
  max_tokens: 64000,
  messages: [{ role: "user", content: "Draft this month's block party notice" }]
)

stream.text.each { |text| print(text) }
puts stream.accumulated_message.usage.output_tokens
```

Since the tool also shows drafts live, the `stream.text` loop stays above the usage line; on a consumed stream, `stream.text` yields nothing.